**Q: New to running Claude Code on our own machines. What file permissions should runners and sessions have?**

Give each runner process, the program that executes Claude Code cloud sessions in your network, its own working directory that no other process on the host can read or write. Then make three things read-only to the session:

- the directory set by `--hooks-dir`
- the wrapper script
- the host's `~/.claude/`

You can do that by building them into the image or by mounting them read-only. Sessions run arbitrary, model-directed code, so set this up before the environment touches production systems. The feature is called self-hosted environments and is in public beta on Team and Enterprise plans.